Priyanka builds a tutoring app in which students meet teachers over video. She copied her join settings from an older project, and in the new React Native app the Zoom Video SDK session join fails. The settings look right to her at a glance.

One capital letter may be the cause. The React Native troubleshooting guide in the Zoom plugin's video-sdk skill, part of the GitHub repository anthropics/knowledge-work-plugins, says to validate the join config fields and their naming when a join fails. It calls out a mismatch by version: the field can be spelled `userName` or `username`.

Because the spelling depends on the version, a config that suits one version may not suit another. Priyanka should go through each field in her join config and confirm whether the version she has installed expects `userName` or `username`.